**Another git host in a self-hosted environment**

Suppose your organization routes Claude Code cloud sessions to its own self-hosted environment and your repository is not on GitHub. The rule that repository cloning requires GitHub is written for Anthropic-hosted environments, so it is not the rule that answers this case. Using a repository on another git host in a self-hosted environment is instead subject to the requirements for starting a session with `--environment`.